**I was putting together some notes on the Zapier plugin for Claude and wrote down that it works with 10,000+ apps. A colleague insists the number is 8,000+. Which of us misread it?**

Neither of you did, because the Zapier plugin listing in the Claude marketplace gives both figures. Its headline description begins, "Automate workflows across 10,000+ apps." Further down, the body text of the same listing says, "Connect 8,000+ apps to your AI workflow." The listing does not explain why the two numbers differ or say which one takes precedence. For your notes, the accurate approach is to record both and say where each appears: 10,000+ apps in the headline description and 8,000+ apps in the body text.